**Q: I keep seeing "Progressive Disclosure" mentioned in MCP circles. What is that group actually for?**

It is a working group of the Model Context Protocol (MCP). MCP servers expose building blocks called primitives, namely Tools, Resources, Prompts and Tasks, and the protocol maintains these as flat lists. The MCP Progressive Disclosure Working Group studies ways to organize those primitives beyond a flat list, and it asks how such organization could help both sides of a connection, the servers that offer primitives and the clients that consume them. Its mission is exploratory: the group looks at several possible ways of structuring primitives and has not committed to a single design.